**Q: Coinbase connector for Claude: which tools deal with orders and portfolios? Exact names, please.**

A: There are five of them. The order tools are `coinbase_orders_list`, `coinbase_orders_get` and `coinbase_orders_fills`. The portfolio tools are `coinbase_portfolios_list` and `coinbase_portfolios_get`. Both groups have a `list` tool and a `get` tool, and only the order group has a `fills` tool.

These belong to the Coinbase connector in the Claude marketplace on claude.com, which lets you view your Coinbase account in Claude, including portfolios and past orders. The connector's access is read-only, so the order tools don't submit anything. To preview or place a trade, you use the Coinbase app.